Learning Commons is a Claude marketplace plugin for K-12 standards, skills, and learning progressions, and its listing makes a claim about the teaching material produced with it. The listing invites users to "Generate more precise, standards-aligned instructional content that supports coherent learning and reflects educational best practices and learning science." That description of the results is the listing's own.